**For EFS on Google Cloud Storage, I've made the bucket, the key, and the custom roles. Do the roles alone let Anthropic in?**

One item is still missing: grants to Anthropic's accounts. A Google Cloud Storage setup for customer-owned storage in Enterprise Frontier Safeguards (EFS, in beta) has four parts, and you create each in your own cloud account: the bucket, an encryption key, custom roles, and the grants. The key's job is to encrypt the bucket. The grants are what give Anthropic access to it. This differs from an Amazon S3 setup, which has three parts and where the roles themselves give Anthropic access.